**Which request field holds the Skills I want Claude to use?**

*Messages API. I guessed a top-level list of Skill names. Wrong?*

Wrong on both the location and the contents. In a Messages API request, Agent Skills go in `container.skills`, which is the `skills` list inside `container`. Each entry identifies one Skill with two values, its `type` and its `skill_id`, so give both for every Skill that you list. The request needs one more piece: the code execution tool must be included, because the Skills run in that tool's container. To check a request, look for three things: a `container.skills` list, a `type` and `skill_id` on each entry, and the code execution tool. Managed Agents uses a different setup, with a `skills` array on the agent.